Per user, per app, per day: those are the three dimensions along which an organization can view activity in Claude for Microsoft 365. The breakdown distinguishes individual people, separates the Microsoft apps in which the Claude add-ins run, and divides activity by day. Anthropic provides this breakdown for its Excel, PowerPoint, Word and Outlook add-ins through the Analytics API.